Planning a cleanup of customer records, an engineer at an event-ticketing platform drafts a job that would issue new identities to clients whenever naming conventions change and repoint their Amazon Bedrock projects to match.

Clients on Enterprise Frontier Safeguards (EFS), which keeps retained prompts and responses in customer-controlled storage, have to be left out of such a job. An EFS end customer's user profile, the record that identifies them to Anthropic, shouldn't change. Where a change is unavoidable, it shouldn't happen more than once in any 30-day period. Repointing is also impossible, because a linked Bedrock project can't move to another profile. A client who needs a different profile is onboarded again from the start, with a new profile and a new project. Neither a project nor a profile may be reused for another end customer.